Who can read the encryption key for MCP Inspector v2's `secrets.json` depends on where that key lives. Kept in a file, it is exposed to readers of that file, and since the Inspector must read it, the same user can as well; this is `MCP_INSPECTOR_SECRET_KEY_FILE`. Kept in the process environment, it shows up in `/proc/<pid>/environ` for the same user or root, in `docker inspect` / `docker exec` for containers, and in the shell profile, `.env` file or Compose file used to launch; this wider exposure comes with `MCP_INSPECTOR_SECRET_KEY`.